**Confirming to the user that a backdrop was taken off**

After a user runs a Claude Code mod's command to remove a backdrop, the transcript can confirm it with a line like `night-sky: the theme is cleared`, where `night-sky` is the mod's name. The message comes from the `reason` on the result of `$.theme.clear()`, available in v2.1.319 or later, which clears the theme whichever mod set it. The `command.run` hook returns that value as its `text`:

```javascript
const cleared = await $.theme.clear()
return { text: cleared.reason }
```